Nobody at Tomasz's game studio has reported a warning, so he assumes the company's LLM gateway works with Claude Desktop. Silence doesn't prove that the model provider is reviewing Claude's actions in Auto mode. Users see no message, and work continues, when the `tool_use` IDs are rewritten or when the provider answers that it couldn't run the review this time. Claude Code's built-in safety check reviews those actions, but only until it ends for all organizations on February 16, 2027.

One exception applies in Claude Desktop 18.57950.2 and later. Where the provider refused to judge a call or found the conversation too long, Claude Code instead refuses an edit or a file command such as `touch` in the working directories, and it asks nobody. Tomasz should test Auto mode checks on one device with each model that his users can select.